**Recorded result of the batch tool notebook**

The Claude Cookbook notebook "Encouraging parallel tool calls with a batch tool" (March 5, 2025) recorded a run on `claude-sonnet-5-5` for the question "What's the weather and time in San Francisco?" With `batch_tool`, a meta-tool that wraps other calls, on offer, the model called `get_weather` and `get_time` directly in parallel. The Python client returned both outputs in one user message, and Claude finished in a single follow-up: "In San Francisco, CA, it's 12:32 PM, and the weather is sunny and 72°F." The two tools were stubs that returned fixed values.